**Annotated rewrite: setting the size of the job in a Claude prompt**

Scope can miss in two directions: a developer gets less than hoped for, or more than was asked. The prompt is the place to state which size is wanted.

*Asking for more.* With current Claude models, anything beyond what the task strictly requires should be requested explicitly. Compare these prompts:

```text
Create an analytics dashboard
```

```text
Create an analytics dashboard. Include as many relevant features and interactions as possible. Go beyond the basics to create a fully-featured implementation.
```

The first is less effective because it leaves Claude to infer the ambition from four words. The two added sentences say outright that a rich result is the goal.

*Setting limits.* The same principle, being clear and direct, includes being specific about output format and constraints. A narrow request can state its boundaries:

```text
Rename the "Revenue" column to "Net revenue" in the dashboard table.
Change only that label. Reply with the edited lines and nothing else.
```

Here the second sentence is a constraint and the third fixes the format.

*Where the model version matters.* Several of Anthropic's model-specific prompting guides list task scope as a difference, under their own headings:

- Claude Sonnet 5.6: unrequested changes.
- Claude Sonnet 5.5: initiative and scope.
- Claude Opus 5: task scope and over-verification.
- Claude Fable 5.2 and Claude Mythos 5.2: approvals, code ownership and caution that builds up.

A developer whose coding assistant runs on one of these models should read that model's guide first, then apply the general technique shown above.